After a refactor, a real-estate listing writer began raising an SDK error about an index being out of bounds. The product has two Claude clients: one drafts property descriptions with four backup models, and the other writes short captions with a single backup. The refactor had them both use one object for remembering which model answered.

That object is the state used by client-side fallback, a beta Claude Platform feature whose SDK middleware retries a refused request on the models that the developer lists. The SDK reports that the state's index is out of bounds when the state has been shared with a middleware that has a longer fallback list. Here the caption client received state that the four-model description client had used.

Each client needs a separate state object. Within one client's conversation, the same object still goes with every request.